**Compacting at a token threshold while using a thread**

A developer who wants threshold-based compaction on a message thread, the server-held conversation in beta on the Claude Messages API, has a single permitted configuration. Omit `instructions`, and turn `pause_after_compaction` on explicitly, because leaving it at its `false` default is one of the variants rejected with status 400. Three platforms offer the configuration: Claude in Microsoft Foundry, Claude Platform on AWS, and the Claude API. The edit that takes these settings is `compact_20260112`.